Blackthorn Forge MCP, Blackthorn's MCP server for events managed in Salesforce, includes a group of reporting tools that Claude can call. According to Blackthorn's listing, they cover dashboards, event metrics, ROI (return on investment), pipeline/finance snapshots, registration funnels, attendee status, session popularity, email performance and donation reports. CSV export belongs to the same group.